An intern at a puzzle-hunt company helps maintain a game-master agent on Claude Managed Agents, and also plans to play in the next hunt. The team wants to keep her from stumbling on solutions while clicking around the Claude Console.

The Workspace Limited Developer role fits, and in the Admin API it is called `workspace_restricted_developer`. She can still create and manage API keys and use the API. In the Console, she cannot open or start sessions, open memory stores, or manage deployments for Claude Managed Agents, and she cannot download or delete files on the Files page.

These limits apply to the Console interface only. They help prevent accidental viewing of session content and are not a security control. With an API key or `ant auth login`, she has the same access as a Workspace Developer.